**Being asked to trust a folder in VS Code, the terminal or the SDK**

If VS Code shows you `Trust this folder in Claude Code?` ahead of a session, the Claude Code extension is requesting the same approval you would give in an interactive terminal session. Running `claude -p` or starting a session through the SDK brings up no such prompt. The approval requested in the terminal and in VS Code is called workspace trust.